A rate of $4 per million input tokens and $20 per million output tokens for asynchronous work belongs to Claude Fable 5.2 and Claude Mythos 5.2 on the Batch API. The figures rise to $5 and $25 for Claude Fable 5.1, Claude Fable 5, Claude Mythos 5.1 and Claude Mythos 5. A listed price doesn't mean open access: only organizations verified by Anthropic can use the Mythos models. Verification comes from applying to whichever Anthropic program fits the use case, and the Cyber Verification Program is one example.